A frontend developer at a game studio is adding badges to an admin screen so that colleagues can tell which roles came from Anthropic and which their administrators can edit. Her draft logic says: if it is not built in, label it custom.

The `source` field on each role in the Claude API's List RBAC Roles response (`GET /v1/organizations/rbac_roles`, Claude Enterprise organizations only) supplies the distinction. It takes one of these shapes:

```json
{"type": "built_in"}
```

```json
{"type": "custom"}
```

Her two-way logic needs a change, though. More values of `type` may be added, so code should not treat every role that is not `built_in` as `custom`. She tests for `"built_in"` and `"custom"` explicitly and adds a third branch that shows a neutral badge for any other value.